After an airline caterer moved its Claude screening service behind the company's standard web stack, Anthropic's calls began counting as failures. That stack compresses every response and redirects old paths to new ones.

Both defaults break Inference hooks, the Claude Enterprise feature in which Anthropic asks an organization's AI security server to allow or deny requests. The verdict body must be uncompressed, and Anthropic reads at most 64 KiB of it. Redirects aren't followed, so the configured URL has to answer directly. Cookies are ignored, so nothing can depend on them.

The developer turns off compression for this route and has the administrator configure the final URL. The scanner's extra output can stay, since unknown fields in the verdict are ignored:

```json
{"action": "allow", "scanner_build": "r12"}
```